"Building your first workflow with Cowork," Anthropic's webinar for new users, has a topic named "Making it stick." It shows how to turn the personal weekly digest built during the session into a scheduled task in Cowork, so that the digest runs automatically every week. The same topic covers where to find what is enabled for the user's organization.